**`ANTHROPIC_BEDROCK_SERVICE_TIER` in Claude Code**

`ANTHROPIC_BEDROCK_SERVICE_TIER` is a Claude Code environment variable that selects the Amazon Bedrock service tier. It takes one of three values: `default`, `flex`, or `priority`. Set it in the shell before launching `claude` to apply it to that terminal session. This example picks the `priority` tier:

```bash
export ANTHROPIC_BEDROCK_SERVICE_TIER="priority"
claude
```